At the end of a research task, an agent may want one last Claude API request in which Claude writes a summary and calls no further tools. Setting `tool_choice` to `{"type": "none"}` forbids tool use for that request. The value is safe on models such as Claude Opus 5.6, Claude Sonnet 5.5 and Claude Fable 5.1, which refuse forced tool use: their 400 applies to `{"type": "any"}` and `{"type": "tool", "name": ...}`, while `none` and `auto` continue to be accepted.